An improvement smaller than the eval's own noise does not count as a win when a developer rewrites prompts to make a Claude app cheaper. If one variant lands within that noise and the next variant does too, editing should end. It should also end after roughly three to four rounds on any single model. These two conditions, back-to-back failures against the incumbent prompt and a per-model cap, form the prompt-round stopping rule of the cost-reduction search.